**Glossary: five terms for reading tool runner code**

**Tool runner.** A beta helper for the Claude API that handles the agentic loop, error wrapping and type safety. It ships in Anthropic's Python, TypeScript, C#, Go, Java, PHP and Ruby SDKs. The Rust SDK has none.

**Iteration.** One pass through the runner, which is an iterable of Claude's messages. On each pass the runner looks for a tool use request in the message. If it finds one, it executes the tool, sends the result to Claude, and hands your loop the next message. Your code never has to forward the result.

**Stopping condition.** An event that ends the loop. There are three. Claude can answer with a message that holds no tool use. The runner can hit `max_iterations`, which counts only when you have set it. Your own code can leave with `break`, and it may do so on any iteration.

**Manual loop.** Code you write yourself to handle tool calls, tool results and conversation state. It suits applications that need human-in-the-loop approval, custom logging or conditional execution. For Rust developers it is the only option, since there is no runner to iterate over or run to the end.

**Async tools.** A Messages API feature that lets Claude continue working while a slow tool runs. The tool runner doesn't support it. The name invites confusion with async functions in your program, such as a Python tool written with `@beta_async_tool` and `async def`. These are unrelated things, and with an async tool function inside the runner Claude still waits for each result.